**Few tools defined in messages, yet the request hits a tool limit**

A Claude Messages API request using the `inline-tools-2026-09-15` beta defines only a handful of tools mid-conversation and still fails with a 400 error about limits. Two other measurements deserve a look. Count the deferred tools (those with `defer_loading: true`) available after each message, since anything above 10,000 is rejected. Then consider the size of the rendered tool text, which can't be larger than 4,194,304 bytes, or 4 MB. Either overage sets `error.details.error_code` to `available_tools_limit_exceeded`.